**Decision guide: which Claude organization should hold the Claude Tag pairing?**

Claude Tag brings Claude into Slack by pairing a workspace with a Claude organization. The link is exclusive: a Slack workspace (or an Enterprise Grid) cannot be paired with two Claude organizations at once. A company with more than one organization therefore has to choose before connecting. Put each candidate through three questions.

**Is the organization on a Team or Enterprise plan?**
Those are the two plans that support Claude Tag. An individual plan is not eligible, and neither is a third-party deployment.

**Is it free of the three configurations that rule out Claude Tag?**
Claude Tag is not permitted in an organization that has any of these:

- Zero Data Retention (ZDR)
- customer-managed encryption keys (CMEK)
- Anthropic's HIPAA configuration for Claude Code and Cowork in local mode

Having just one of the three disqualifies the candidate. If other Claude products at your company need them, ask your account team about a separate Claude organization that would hold the Slack pairing.

**Is one of its own Owners available to pair?**
Pairing is restricted to an Owner or Primary Owner of the organization that will hold the pairing. Ownership does not carry across organizations, so someone who is an Owner only in organization A cannot pair a workspace to organization B. If you end up using a separate organization for Slack, the person who pairs needs the Owner role in that one.

A candidate that passes all three questions meets the plan, configuration and role requirements. If several pass, pick one, because the workspace pairs with only one at a time.